**My print materials are done. Can Claude carry the look over to a website?**

*I have cards and a flyer but no online presence, and I've never deployed a site.*

Claude can digitize your existing print materials and develop new digital content from them. One approach is to request an HTML page that matches the print aesthetic, listing the parts you want: a café might ask for a hero section with the logo, a menu with prices, and location and hours. In the same message, add "Then walk me through how to deploy it on Netlify or GitHub Pages," and Claude guides you through the deployment steps.